**Q: As an engineer, I'd like specifics. What did Claude Sonnet 4.5 actually change for Crunched's system for finding context in Excel workbooks?**

Anthropic's case study on Crunched, an AI Excel analyst, names three capabilities of Claude Sonnet 4.5 that extended the company's context searching system, the component that gathers the right information for each task. Parallel tool calling let Crunched gather context from multiple workbook locations at once. The extended context window let the system process more information at once, which reduced the risk of missing critical dependencies. Low latency enabled the real-time iteration speed that power users demand. Co-founder Michael Sakowski said, "Sonnet 4.5 is the best booster of our context searching system—it increased its range by a lot."